**How are Managed Agents event names organized? I want to route them in my handler without memorizing every one.**

Claude Managed Agents names the events a session sends you in dot notation, and the part before the dot is a namespace you can route on. There are four:

- `agent.*` covers agent output and tool activity, such as `agent.message` and `agent.tool_use`.
- `session.*` covers session and thread state, updates, usage and errors, such as `session.status_idle` and `session.error`.
- `span.*` marks model requests and outcome evaluation, such as `span.model_request_start`.
- `workflow_run.*` follows workflow runs, such as `workflow_run.created`.

The stream also echoes events you sent yourself under their `user.*` types, so a router needs a branch for those. The stream-only preview events `event_start` and `event_delta` are the exception to the dotted convention.